Six Zoom RTMS event numbers track a transfer in Zoom Contact Center voice: initiated is 18, canceled is 19, accepted is 20, completed is 21, rejected is 22 and timed out is 23, with names running from `TRANSFER_INITIATED` to `TRANSFER_TIMEOUT`. Five more cover conferences. A canceled conference is 24 (`CONFERENCE_CANCELED`), and a conference participant is canceled at 25, invited at 26, rejected at 27 and timed out at 28 (`CONFERENCE_PARTICIPANT_TIMEOUT`). The Zoom plugin for Claude places all eleven in the enum `RTMS_ZCC_VOICE_EVENT_TYPE`.